# How to start using a newly installed Claude plugin in chat, Cowork, and Claude Code

Installing a Claude plugin records it on your account for the organization you're in, so its components follow you wherever you use that account. The first step differs by app.

## Chat

The plugin's skills, commands, and connectors are available in conversations on the web, desktop, and mobile. In claude.ai or the Claude desktop app, you can simply describe your task, and Claude loads a skill (the plugin's instructions for a kind of task) when the task matches. To choose a skill yourself:

1. Type `/` in the message box. Each skill in the menu is shown with the name of the plugin it came from.
2. Narrow the list by typing the plugin's name or `plugin-name:skill-name`.
3. Select the skill.

## Cowork

Start a new task. The plugin's skills, commands, agents, and connectors load the next time a task starts. From there, either describe the work so that Claude loads the matching skill, or run a command:

```
/plugin-name:command
```

Cowork runs the plugin's agents as well.

## Claude Code

1. Start a session signed in to the same account. The plugin downloads as a synced plugin.
2. Load it by running `/reload-plugins` in that session, or by starting Claude Code again.
3. Run a skill:

```
/plugin-name:skill-name
```

Syncing goes from your account to Claude Code. A plugin that you install from the Claude Code command line isn't added to your claude.ai account.